EFS, short for Enterprise Frontier Safeguards, is in beta. On Claude Platform it is one of the ways to get access to customer-managed keys (CMEK), which are keys held in your own key management service that Anthropic uses to encrypt your data. EFS is available under your agreement with Anthropic, for example the Internal use only terms, the Commercial Terms of Service (https://www.anthropic.com/legal/commercial-terms) and the Service Specific Terms (https://www.anthropic.com/legal/service-specific-terms).